# Review: a team runbook for /ship in Claude Code

A teammate proposed these notes for `/ship`, the Claude Code command that opens a pull request, reviews it, and starts a watch (Claude's ongoing work on the pull request).

```text
1. Ask rule on Bash(git push *): every push needs approval.
2. Our PreToolUse hook screens every git command.
3. The repository's git hooks check every commit.
4. Claude Code blocks merges, so a watch can't merge.
```

**Line 1 overstates the rule.** `/ship` can still make its own commit and push without that prompt. During a watch the rule does apply, in auto mode too, and the watch waits for an answer. A deny rule on `Bash(git push *)` makes `/ship` leave those steps to you, but then no watch starts.

**Line 2 is wrong.** Tool hooks such as `PreToolUse` and auto mode's check don't run for `/ship`'s own commit and push. During a watch they also miss the `gh`, `glab` and `git` commands that Claude Code runs itself outside the sandbox. In VS Code and the Desktop app, `/ship` can skip its commit and push when the organization or repository has a `PreToolUse` or `PermissionRequest` hook on shell commands.

**Line 3 is half right.** Git hooks run for `/ship`'s own commit and push, which Claude Code performs outside the sandbox. When Claude acts during a watch without a message from you, its fetches, merges, commits and pushes skip them through this form:

```text
git -c core.hooksPath=/dev/null push
```

Native Windows uses `git -c core.hooksPath=//./NUL push`.

**Line 4 needs limits.** On unprompted turns, the block covers Claude's direct `gh` and `git` commands that merge, approve, turn on auto-merge, or force-push. A permission rule or hook can let commands past it. The watch uses your sign-ins, so it could still merge where branch rules let you merge without another approval.